A laboratory manager learns that her lab will process blood samples for a trial and asks whether the written quality procedures apply only to the clinics. They apply to her too: the NIH/FDA clinical trial protocol template in Anthropic's clinical-trial-protocol skill says each site, both clinical and laboratory, should have standard operating procedures (SOPs) for quality management. Those SOPs describe how data and, when applicable, biological specimens will be evaluated for compliance with the protocol, ethical standards, regulatory compliance, and accuracy in relation to source documents. They also list the documents to be reviewed, who is responsible, and how often reviews happen. The template's examples are case report forms (CRFs), clinic notes, product accountability records, specimen tracking logs, questionnaires, and audio or video recordings.